"How the Claude Code team does code review" is a webinar that Anthropic scheduled for November 18, 2026, from 12:00 to 1:00 PM PT. Its featured speaker is Morgan Westlee Lunt, a product manager (PM) on Claude Code at Anthropic. The announcement said the hour would cover three things: each layer of the review process, the places where humans stay in the loop, and how attendees can adopt these practices on their own teams.